A `compaction` block arrives in the response content when the Claude API's compaction beta (server-side summarization of earlier context, on Fable / Mythos 5/5.1/5.2, Opus 4.6+ and Sonnet 4.6+) is in use. The client must include that block in the requests that follow. With the Claude TypeScript SDK, pushing the complete content array as the assistant turn takes care of it:

```typescript
messages.push({ role: "assistant", content: response.content });
```

Pushing only the extracted text string leaves the block out of the history.